**Q: Opus, Sonnet, Haiku: what do the tokens cost on each?**

Claude API prices are quoted per 1M tokens, with one rate for input (what you send) and a higher rate for output (what the model writes):

| Model | Input per 1M tokens | Output per 1M tokens |
|---|---|---|
| `claude-opus-5-6` | $4.00 | $20.00 |
| `claude-sonnet-5-6` | $2.00 | $10.00 |
| `claude-haiku-5-5` | $0.10 | $0.50 |

For all three models, an output token costs five times as much as an input token. As a worked example, 1M input tokens plus 1M output tokens comes to $24.00 on `claude-opus-5-6`, $12.00 on `claude-sonnet-5-6` and $0.60 on `claude-haiku-5-5`. These figures apply to those exact model IDs.